**Q: The host for our Claude Enterprise MCP tunnel can't reach `api.anthropic.com`. Which certificate approach does that leave?**

It rules out the setup token. Go through the options in order and take the first that fits:

1. **Your own server certificate**, when the certificate authority (CA) key must stay out of the deployment. You create a dedicated CA, and you issue and renew the certificate.
2. **Your own CA**, when the deployment can't have a setup token or access to `api.anthropic.com`. You create the CA, and its key is in the deployment.
3. **Setup token**, when neither fits. The CA key is in the deployment.

Your case is option 2, unless option 1's condition also applies. Both count as "your own certificates", so tell the Owner that no setup token is needed.